An admin at an engineering firm drew up a short list of approved websites for Claude to open. A project manager confirms that other sites are out of reach for her, but a developer mentions that he pulled a page from an unlisted site that same morning.

Both reports fit how Claude Desktop on 3P works, the setup where the app uses a third-party inference provider. In Cowork and Chat, web fetch reaches only the hosts listed in `coworkEgressAllowedHosts`. In Code, that list doesn't block fetches to other hosts, and the developer was working in Code.

To let the project manager open a supplier's site, the admin adds its host to `coworkEgressAllowedHosts`. He shouldn't count on the list to restrict what Code fetches.